# How `SubagentStop` matchers treat an empty `agent_type`

The `matcher` of a Claude Code `SubagentStop` hook filters on `agent_type`, which is an empty string when an internal agent finishes in a session that runs without an agent name. A matcher that names agent types doesn't match that empty value. The hook does run for those events when its matcher is omitted, is `""`, is `"*"`, or is a regular expression that matches an empty string.